**Web search or fetch comes back empty in a Claude Managed Agents session**

An agent can have `web_search` or `web_fetch` enabled and still get no search result or page. Enabling the tools is only part of the setup when the environment, which defines the sandbox, uses `limited` networking. In that mode the tools are confined to the hosts the environment lists, and with none listed they return nothing. To fix this in Claude Managed Agents, add the sites the job needs to the environment's `allowed_hosts`.